`$.http.fetch` is the mods API call that a Claude Code mod (a plugin running code inside Claude Code) uses to make a network request. Claude Code refuses it for every mod when the organization's policy doesn't allow WebFetch. Turning off the WebFetch tool is a different matter: with `CLAUDE_CODE_DISABLE_WEB_FETCH` set, or a `WebFetch` deny rule in managed settings or any other settings file, mods can still send `$.http.fetch` requests.